**Decision guide: web redirect or In-Client OAuth for a Zoom App**

The partner-built Zoom plugin in Anthropic's knowledge-work-plugins GitHub repository contains a skill named zoom-apps-sdk, and that skill includes an example called "In-Client OAuth with PKCE". The pattern authorizes users without leaving the Zoom client, and the example describes it as the best UX for returning users. It sets two approaches side by side, which reduces the choice to a few questions.

*Is this the initial install from the Marketplace?* Use the web redirect. This approach opens a browser and then redirects back.

*Is this a subsequent authorization?* Use In-Client OAuth. The user sees a popup inside Zoom, and no redirect takes place.

*Is the user already authorized?* Then no prompt is needed. The example's frontend calls `/api/auth/status` before it starts any authorization and shows the app at once when the answer is positive. The backend treats a user as authorized only when tokens exist in the session and their `expires_at` value is later than `Date.now()`.

When the in-client route applies, it runs in four moves. The frontend requests `GET /api/auth/challenge` and receives `{ codeChallenge, state }`. It passes both values to `zoomSdk.authorize({ codeChallenge, state })`, and Zoom shows the user an "Authorize" popup. Once the user clicks "Allow", the `onAuthorized` event fires with `{ code, state }`. The frontend then sends that pair to `POST /api/auth/token`, where the backend validates the state and exchanges the code for an access token.